**Replying to a user while slow work continues**

A user types a question while Claude is waiting on a slow custom tool. With async tools in the Claude API (on a model that supports them), end the delay and build one message: the wait answer and any late tool output come first, and the user's words come last. When work remains in progress, Anthropic suggests an extra instruction:

```text
If a message from the user follows that you have not answered and it needs a tool call, make that call now. Otherwise write your reply in a response with no call, even if you can only say that the work is still running. Do not call wait in that response.
```

It is appended, after a space, to the `content` of the `tool_result` that answers the `wait` call.